**Q: I have a spare cloud server. Any reason not to host Anthropic's Email Agent Demo there so a few friends and I can log in and share it?**

There are three reasons, and Anthropic's security warning for the demo lists all of them. First, the Email Agent Demo, a sample email client built on Claude and the Claude Code SDK, keeps your email credentials in plain text environment variables. Second, it has no authentication and no multi-user support, so there is no login to give your friends and no notion of separate users. Third, it was not designed to meet production security standards. For these reasons the application should only be run locally on your personal machine. If your friends want to try it, each of them should run a copy on their own computer.